A small bakery owner, Noor, has a CSV file of daily sales and no patience for building charts in a spreadsheet. She wants to see the pattern and poke around in it.

Custom visuals in Claude fit this. The feature is in beta and available on web and desktop only. When a diagram, chart or interactive element would explain something better than text, Claude can build one from scratch right in the conversation. Noor uploads her CSV, asks how sales changed over the months, and Claude can render a chart she can explore.

The same feature helps with explanations. If she later asks how some process works, such as how an order moves from checkout to delivery, the answer might come as a flowchart. For either result she needs to be on Claude's web or desktop app, not on her phone.